# Worked example: a Claude Code sign-in that won't renew behind a gateway

Priya signed in to Claude Code without an API key. Her `ANTHROPIC_BASE_URL` points at her company's LLM gateway, a proxy between Claude Code and the model provider that only serves models. She runs v2.1.358.

**First error.** A session fails with:

```text
User OAuth refresh failed (HTTP 404)
```

Claude Code v2.1.358 and earlier asks the gateway to renew this kind of sign-in, and a model-only gateway can't do that. Version 2.1.359 and later renews it at `platform.claude.com`, so Priya updates. Had her release channel not offered that version yet, she would have set a credential that the gateway accepts, which overrides the sign-in.

**Second error.** After the update she sees:

```text
This sign-in renews at https://platform.claude.com, even with ANTHROPIC_BASE_URL set. Allow it on your network
```

Renewal now targets the right host, but Claude Code can't reach it from her network. The direct fix is to allow `platform.claude.com`. Her network team can't make that change, so she takes the fallback and sets the bearer token that her gateway team issued:

```bash
export ANTHROPIC_AUTH_TOKEN="$GATEWAY_TOKEN"
```

The gateway credential overrides the sign-in that needed renewing.

**A later symptom.** Months afterward, Priya's team retires the gateway and she removes its configuration. Claude Code then prompts her to log in over and over. Repeated login prompts after gateway configuration is removed usually trace to credential storage and not to the gateway, so she investigates it as an authentication error.